Members who can manage encryption keys are the usual recipients of Anthropic's email when a customer-owned bucket fails a check in Enterprise Frontier Safeguards (beta). Two platforms are exceptions. On Claude Platform on AWS and on Claude Models on Google Cloud (Anthropic managed), Anthropic usually writes to the person who completed the organization's setup instead. In every case the email is usual rather than guaranteed.